Retaliation, leave-law interference, discrimination and whistleblower claims each have a matching question in Anthropic's employment-legal plugin. For retaliation: has the employee recently filed an HR, ethics hotline or regulatory complaint? For leave interference or retaliation: are they on, or just back from, FMLA (Family and Medical Leave Act) or state-equivalent, disability, parental or military leave? For discrimination: did a protected class recently become known, through a pregnancy announcement, religious accommodation request or disability disclosure? For federal and state whistleblower statutes: did they raise concerns about illegality, safety or fraud? These are default flags in the termination-review skill.